**`go get` command for the Anthropic SDK for Go**

The `go get` command below adds the Anthropic SDK for Go, the library for calling the Claude API from Go, to a project as an explicit dependency:

```sh
go get -u 'github.com/anthropics/anthropic-sdk-go/v2@v2.27.0'
```

Its argument has two parts. The path `github.com/anthropics/anthropic-sdk-go/v2` identifies the library, and `@v2.27.0` pins the version, so the command installs v2.27.0. The SDK needs Go 1.25 or later.